**Reading or changing one workspace on the Claude platform**

To read one specific workspace through the Claude platform's Workspaces API, a caller places that workspace's ID at the end of the path and sends GET. To modify the same workspace, the caller keeps the path and switches the method to POST.

```
GET /v1/organizations/workspaces/{workspace_id}
```

```
POST /v1/organizations/workspaces/{workspace_id}
```

The first request is the operation called Get Workspace. The second, with POST as its method, is called Update Workspace.